The HIPAA-ready Enterprise plan for Claude includes Claude Code in the seat, but Claude Code is not covered under the HIPAA-ready offering. Claude Code is Anthropic's command line tool for using Claude models in the terminal. Inclusion and coverage are separate matters on this plan: a member has the tool, yet the HIPAA-ready offering does not extend to it.